**A new field appeared on our Access Transparency events. Is it automatically covered by the log's proofs?**

Not automatically. Proofs from the transparency log (beta) cover a leaf, which is the deterministic serialization of an event's documented fields that gets appended to your log. A leaf version determines which fields go into that serialization. A field added to events later becomes covered only once a leaf version includes it. The same limit applies to some existing data: served fields that no leaf version includes, such as `workspace_uuid`, fall outside the proof. You can still read such a field from the Activity Feed, but a passing inclusion proof says nothing about whether its value was altered.